The optional `paired` field of a hillclimb/v2 `Variant` stores the paired per-case delta versus baseline, by split and then by metric id. Each value is a `PairedDelta`, whose `significant` flag is true when the confidence interval excludes zero. The renderer gates cell heat-tinting on that flag, leaving within-noise differences neutral, and the numbers remain in the field for audit.

```ts
paired?: { [split]: { [metric_id]: PairedDelta } }
```